**My typed client declares a spend limit's amount as an integer. That should match what the Claude API returns, right?**

That would not match the example response of Get Spend Limit (`GET /v1/organizations/spend_limits/{spend_limit_id}`, in the beta organization API), where `amount` is a string and not a number. The relevant part of the response looks like this:

```json
{
  "amount": "50000",
  "currency": "USD",
  "is_enabled": true,
  "period": "daily"
}
```

Note the quotes around `"50000"`. Declare `amount` as a string, and convert it yourself if you need arithmetic. Next to it, `currency` (`"USD"`) and `period` (`"daily"`) are also strings, and `is_enabled` is a boolean, `true` in this example.